**Glossary: five terms for running MCP servers in Claude Managed Agents**

Claude Managed Agents (beta, header `managed-agents-2026-04-01`) lets an agent use external tools through Model Context Protocol (MCP) servers. The agent definition lists each server by name and URL in `mcp_servers`. The terms below describe what happens once a session starts.

**Vault.** A collection of credentials that you register a single time and afterward refer to by ID. Secrets live here rather than in the reusable agent definition.

**`vault_ids`.** The session creation parameter that attaches vaults, and so supplies the session's MCP credentials. In the Python SDK:

```python
session = client.beta.sessions.create(
    agent=agent.id,
    environment_id=environment.id,
    vault_ids=[vault.id],
)
```

**`mcp_server_url`.** The field on a vault credential that says which server the credential is for. Credentials of type `static_bearer` or `mcp_oauth` are paired with servers by URL, so this value has to refer to the same server as the `url` in the agent's `mcp_servers` entry. On Amazon Bedrock, AgentCore Gateways replace server URLs.

**`session.error`.** The event through which a running session reports a failing MCP server. It names the server in `mcp_server_name` and carries a `retry_status`. The error type is one of two values, `mcp_connection_failed_error` or `mcp_authentication_failed_error`.

**Truncated preview.** What reaches the model in place of an oversized MCP tool result. Output longer than 100,000 characters, about 25,000 tokens, is written to a file in the sandbox automatically. The preview arrives with that file's path, and the full content can be read from there.